**Events in my Zoom Meeting SDK web app seem random. That has to be a signature problem, right?**

The Zoom plugin's Web Component View runbook points somewhere else. Its fast decision tree traces random event behavior to listeners that were attached multiple times or detached too early. Signature claims appear on a different branch, the one for 401 and signature errors. So review where your code attaches and removes its listeners. The runbook places handler registration in the first lifecycle step, alongside SDK initialization, and places the removal of listeners and subscriptions in component or app teardown. The plugin is part of Anthropic's `knowledge-work-plugins` GitHub repository.